**If one request in my Message Batch pauses, does the whole batch stall?**

*I turned on Resumable Messages for the requests in a big Claude Message Batch. If Claude pauses on one long output, is everything else stuck waiting for me?*

No. With Resumable Messages, a beta feature that uses the `resumption-2026-10-08` header, the pause belongs to the individual request. A request that enables the feature can pause before Claude finishes its turn, but the Message Batch itself doesn't pause, so you have no stalled batch to restart. The batch runs until it ends, and you pick up the unfinished turn afterward by resuming it in a later batch. Think of it as one turn spread over several batches.